Two operations keep a self-hosted worker busy: checking its queue for work and returning results to the sessions it serves. On the Claude API, one credential authorizes both in Claude Managed Agents (beta), and its reach ends at the work queue of a single environment. Group many workloads in one environment and that credential touches all of their sessions; spread them out and it touches fewer. The credential is the environment service key, `ANTHROPIC_ENVIRONMENT_KEY`, which cloud-platform workers replace with the platform's own credentials.